One page, waiting when the desk arrives, can tell an operations team about five things: overnight breaks, fails, margin calls, escalations, and the follow-up for each break. Breaks are mismatches found in reconciliation, and fails are trades that did not settle. Claude drafts this brief in the use case called "Briefing the team before market open", which Anthropic describes in its guide "The AI Investment Firm".